**Two habits for long Claude Code sessions**

Scoping and steering are the two habits that make long Claude Code sessions manageable. Scoping happens before Claude starts: the work gets defined up front, typically with plan mode. Steering happens while Claude runs, using tools such as compaction and rewind to keep it pointed the right way. These habits matter for long tasks like refactoring across a dozen files or building a new feature, which can take hours. A quick task is simpler: you ask, Claude works, and you check the result.